**Fallback values for host style variables in MCP Apps**

A fallback value is what follows the first comma in a CSS `var()` call. In an MCP App, the widget that Claude displays in a sandboxed iframe, fallbacks should accompany references to Claude's host style variables, the CSS custom properties that Claude passes to the widget in `hostContext.styles.variables`. Their job is to keep the widget readable when it is rendered outside a host.

```css
body {
  color: var(--color-text-primary, light-dark(#141413, #faf9f5));
}
```

Here `--color-text-primary` is Claude's variable and `light-dark(#141413, #faf9f5)` is the fallback.